**I've run risk assessments for years, so I'm curious how the Bio-Research plugin from Anthropic structures its own. What gets listed and how is it scored?**

That work happens in Phase 1, Anticipate Failure Modes, of the plugin's Adversity Response Planning skill. The researcher lists likely adversity scenarios under five categories: technical failures (such as a method not working or a signal that is too low), biological surprises, competition (someone scoops you), resource issues (funding, equipment, access) and timeline pressures. Every scenario then receives three ratings. Likelihood is Low, Medium or High, and impact if it happens uses the same scale. The third rating is when it might surface: early, mid or late.